**Batch processing and the SDK tool runner: both excluded**

Batch processing and the SDK tool runner are two ways of sending work to Claude that async tools don't support. Inside a batch, any request containing the wait tool or `status` ends with an `errored` result. The tool runner is likewise unavailable. An application that needs async tools therefore builds its own async tool loop and calls the Messages API directly.